A large reference document included in every Claude API prompt adds input tokens even when a call needs only one part of it. Moving the document behind a tool or skill lets the model retrieve sections on demand, unless most calls consult most of the document anyway. The idea behind this move, giving the model what the task requires and having it fetch the remainder, is called progressive disclosure, and it is how input tokens are cut in Claude API cost optimization.